**Q: A team handed me a Git repo of plugins and wants it hooked up as a marketplace in our Claude Enterprise org. I'd rather not connect it and then find out something's wrong. Is there a way to check it first?**

There is. The Plugins API has two validation endpoints for checking marketplace content before you connect it:

```
POST /v1/organizations/plugin_marketplaces/validate_repository
POST /v1/organizations/plugin_marketplaces/validate_archive
```

Neither path contains a `{marketplace_id}`. Like the other Plugins API endpoints, both require an Enterprise Admin API key. Validation and connection are separate steps: once you're satisfied with the check, the marketplace is created and connected to its repository in claude.ai, since the API doesn't perform that step.